When some documents may be privileged or nobody has screened them yet, a timeline can still be built if each entry shows its privilege status. Every entry then carries a `priv` value: `review` where provenance is unclear, `flag` where the material is potentially attorney-client, work product or common interest, and `ok` where it is clearly non-privileged. By default the Statement-of-Facts variant drops flagged entries, and the output marks them visually. This handling is posture B, "Mixed or not yet screened", in the `/chronology` skill of Anthropic's claude-for-legal litigation-legal plugin.